Marta starts a Claude Code cloud session with two repositories attached, her company's API and its web front end. The API repository has a small script that installs packages whenever a session starts, and it works in her single-repository sessions. This time nothing gets installed.

Her script is wired up as a SessionStart hook, a command Claude Code runs after it launches, defined in the repository's `.claude/settings.json`. In an Anthropic-hosted cloud environment, a session that holds several repositories loads hooks from none of their `.claude/settings.json` files, so her hook never fires.

She should move the install commands into a setup script, which runs in cloud sessions before Claude Code launches. Marta adds it in the environment dialog at claude.ai/code and starts a new session so that the change applies.